A colleague pasted the JSON description of a remote MCP server into a chat with Bashir. He has the text but no address to fetch it from, and he considered starting a throwaway web server just to serve it. The MCP Inspector web client makes that unnecessary. The JSON is a Server Card (SEP-2127), which the web client has handled since version 2.21.0, and card JSON can be pasted straight into **Import from registry config**.

Bashir opens **Add Servers → Import from Server Card…** and follows the link on the first step to **Import from registry config**, then pastes the JSON. The card's remotes, the endpoints it lists, are configured the same way as when a card is fetched from a URL, with the declared variables and headers shown as form fields.